**True or false: four claims about Claude Fable 5.2**

**1. "Thinking on Claude Fable 5.2 is controlled by a token budget that the developer sets."**
False. A manual budget, `budget_tokens`, belongs to extended thinking on earlier models. Claude Fable 5.2 uses adaptive thinking: the model chooses how much to think, guided by the effort parameter. The mode is always on and cannot be turned off. Claude Opus 5.6 and Claude Sonnet 5.6 also have adaptive thinking always on, while Claude Haiku 5.5 has adaptive thinking but is not listed as always on.

**2. "A Claude API request that omits effort gets a higher level on Claude Fable 5.2 than on Claude Opus 5.6."**
True. The default is `high` for Claude Fable 5.2. It is `medium` for Claude Opus 5.6, Claude Sonnet 5.6 and Claude Haiku 5.5.

**3. "The `output-300k-2026-03-24` header is supported on every recent model."**
False. This beta header applies to the Message Batches API, where it allows up to 300k output tokens on nine models: Claude Opus 5.5, Opus 5, Opus 4.8, Opus 4.7 and Opus 4.6; Claude Sonnet 5.5, Sonnet 5 and Sonnet 4.6; and Claude Haiku 5.5. Claude Fable 5.2 is absent from that list.

**4. "A prompt cache read always costs a tenth of the input price."**
False. The share of the base input price depends on the model. Claude Fable 5.2, Claude Fable 5.1, Claude Mythos 5.2 and Claude Mythos 5.1 charge 2.5%. Claude Opus 5.6, Claude Opus 5.5, Claude Sonnet 5.6 and Claude Sonnet 5.5 charge 5%. The 10% rate holds for the remaining models.